Zero data retention eligibility extends to thinking, the feature that lets Claude reason about a request before writing its answer. The applicable endpoint is the Messages API's `/v1/messages` when the request includes `thinking`. The eligibility is conditional in one respect: restrictions apply to Covered Models. An organization that needs zero data retention can use thinking on those requests, and has to take the Covered Models restrictions into account when it does.